A sports reporter named Tomás has ten seasons of goal totals and one point to make: the league's smallest club has climbed steadily. He doesn't know which kind of chart shows that best, and he would rather not reshape the columns by hand.

With the Flourish Connector, a plugin for Claude, his part has two steps. He gives Claude the data, and he describes the insight he wants to highlight or the story he wants to tell, in this case the small club's rise. According to the plugin's listing in the Claude marketplace, the connector then does four things. It chooses a suitable template, prepares the data, creates the visualization in his Flourish account, and gives him an edit link. The choice of template is therefore something Tomás can leave to it.